**A gateway that trusts only the certificates it remembers**

Years ago, a podcast network's infrastructure team configured its gateway to accept only specific, stored certificates for each outside service, a practice called pinning. The episode-summary tool reaches the Claude API through that gateway, developers open the Claude Console through it, and producers use claude.ai the same way.

This setup was among those affected by a change announced on December 18, 2026: the TLS certificates for the Claude API, the Claude Console, and claude.ai were moving to P-384 keys. Most clients needed no changes. Anyone who pins Anthropic's certificates was asked to check those pins, so the team should review its entries for all three services. There was a second case to rule out: a client or proxy on TLS 1.2 without P-384 needed TLS 1.3 (recommended) or P-384 enabled.